A map widget in an e-book publisher's usage dashboard crashes on an unexpected label: some Claude usage carries neither `us` nor `global` as its location, only `"not_available"`. The developer suspects corrupt data.

The value is expected. In reports from `/v1/organizations/usage_report/messages` (legacy Usage and Cost API, Claude Console organizations), `inference_geo` is the data residency dimension. Models released before February 2026, that is, prior to Claude Opus 4.6 and Claude Sonnet 4.6, don't support the `inference_geo` request parameter, so their usage comes back as `"not_available"` for it.

The widget should treat the label as a third category. It also works as a filter value that targets those older models:

```text
inference_geos[]=not_available&group_by[]=model
```

Adding `group_by[]=model` shows which older models produced the usage. The request needs an Admin API credential, and new integrations should use the Usage and Cost Analytics API, which is in beta.